The competitive-brief skill in Anthropic's product-management plugin names five places to look when extracting a competitor's positioning. These are the homepage headline and subheadline, the product description on app stores or review sites, sales pitch decks (which are sometimes leaked or shared by prospects), analyst briefing materials, and, for public companies, the language used on earnings calls.